**Version 2.1.246 and restoring plan mode in Claude Code**

Claude Code v2.1.246 is the minimum version for getting plan mode, one of its permission modes, back on two resume paths. One is the non-interactive path, meaning `claude -p` with `--resume` or `--continue`, where additional conditions must also be met. The other is the VS Code extension's chat panel. There, on that version or a later one, a conversation left in `plan` reopens in plan mode unless a VS Code-specific exception applies.